An agent at a publishing-software firm converts entire textbooks into accessible web pages through the Claude API. Its reply-length ceiling was copied from a small chatbot project, and chapters sometimes arrive truncated yet get marked as done.

For agentic work, set `max_tokens`, the cap on a single response, to 64,000. When one cut-off attempt is costly, as it is when a whole textbook job must be restarted, use 128,000, which is the maximum.

Two more changes go with the larger value. First, stream responses of that size, receiving the output as it is generated. Second, check why each response ended: `stop_reason: max_tokens` means that the cap cut it off, and the application should treat that as a failure. The truncated chapters were accepted because that check was missing.